**Q: New to this. How does the small-business plugin show me which contractors I still need a W-9 from?**

For every payee flagged for a 1099, the tax-season-organizer skill in Anthropic's small-business plugin checks whether a W-9 or EIN is on file in the ledger and assigns one of three statuses. "On file" (✅) means an EIN or SSN is recorded in the ledger's vendor or contact record. "Missing" (⚠️) means no W-9 is on file and it must be collected before filing. "Unknown" (❓) means the status cannot be determined from the available data. The payees marked missing are the ones you need to collect W-9s from.